A screen video recording can arrive alongside the pull request (PR) for a bug fix, showing that the agent clicked through on its own to confirm that things now work. Cognition CEO Scott Wu used this example when Anthropic asked what working with his company's AI software engineer is like. The whole idea, he said, is for people to deal in higher-level decisions and trade-offs instead of each small detail of the code. The agent he was describing is Devin.